# Worked Example: Scheduling a Claude Desktop Move from the Salesforce Beta

An IT team runs Claude Desktop with Salesforce's beta plugin and beta hosted MCP server. Its deadline is March 8, 2027, the day Salesforce retires that server. The team has three jobs to schedule: redo the Salesforce org preparation, update the two Claude Desktop entries (the plugin marketplace and the managed MCP server), and get every user onto the new Salesforce plugin.

**Week 1: Salesforce.** Preparation comes first because the server entry needs what it produces. The org is a production org, so the Salesforce admin confirms usage-based billing, which Salesforce requires there but not in a sandbox. She then registers Claude Desktop in the Headless Toolkit App as an agent running on each user's local machine, with `http://localhost:53280/callback` as the redirect URL. She copies the new Consumer Key, which serves as the OAuth client ID, and activates the **Salesforce** MCP server.

**Week 2: the entries.** Changing the marketplace and server entries is the point at which the beta's plugin stops working. The team therefore picks a day, tells users ahead of time, and sends the install instructions that same morning.

**Same day: users.** Each person does the following in Claude Desktop:

1. Open **Plugins**, find the section with the marketplace's name, select the Salesforce plugin, and click **Add**.
2. Return to **Plugins** and click **Add** next to **salesforce** under **From your organization**.
3. Sign in to Salesforce in the browser.

The team sets all of these dates well ahead of March 8, 2027, leaving time for anyone who is away that week.